Tomás administers claude.ai for an accounting practice on a Team plan. He has been messaging staff one by one about a plugin the practice built, and half of them never got around to adding it.

Organization settings on claude.ai can put the plugin on members' accounts for him, on Team and Enterprise plans. He opens **Organization settings > Plugins & skills** and adds the Git repository that holds the plugin. Then he sets an availability for each plugin, for example **Installed by default** or **Required**. The layout can differ: when organization settings show **Policy** as a page of its own, he performs both steps from **Plugins**. Before adding the repository, he should check it against the organization sync rules, which are stricter than Claude Code's about repository visibility and plugin source types.